**Why a Claude Tag attachment lookup can return 404**

A 404 from looking up a single Slack attachment of a Claude Tag Bundle can mean that the attachment has been detached. It can also mean that the `target_id` in the path points to a Bundle Target, the object for such an attachment, that belongs to a different Bundle. The lookup in question, in Anthropic's beta Claude Tag API, is Get Bundle Target, which fetches one Bundle Target:

```
GET /v1/organizations/claude_tag/bundles/{bundle_id}/targets/{target_id}
```